**`client.beta.sessions.create` with a memory store (Python)**

In the Python SDK, `client.beta.sessions.create` starts a Claude Managed Agents session and can attach a memory store, the beta feature for documents that persist across sessions. Pass the agent ID, the environment ID, and a `resources` list whose entry has the type `memory_store`. Here `agent`, `environment` and `store` are objects created earlier.

```python
session = client.beta.sessions.create(
    agent=agent.id,
    environment_id=environment.id,
    resources=[
        {
            "type": "memory_store",
            "memory_store_id": store.id,
            "access": "read_write",
            "instructions": "User preferences and project context. Check before starting any task.",
        }
    ],
)
```

The `access` and `instructions` keys are optional.